Old values files and the old Compose directory are what an earlier release of self-hosted Claude Managed Agents starts from when you roll back an upgrade. If the agent identity signing key, which signs tokens naming agents, was changed or leaked since then, those files may hold or name an earlier key. In that case, swap in the key currently in use and its files before rolling back. Also make `published_key_files` match the settings in use, because the old list can put a leaked key back into your key set.